# Choosing a Google connector for Claude: a decision guide

A connector links Claude to an outside service so that Claude can work with the data there. Google data is spread over several products, and the right connector depends on where the information lives and what you want done with it.

**The answer is in an email.** Use the Gmail connector. Claude can search your mail and answer questions from it. It can also draft, send, reply to, forward, and label messages, move them to Trash, or mark them as spam. Gmail is available on every Claude plan: Free, Pro, Max, Ultra, Team, and Enterprise. On Team and Enterprise, an Owner or Primary Owner has to enable it before it appears in your connector list. In some settings, such as **Auto**, Claude can send and change email without asking first.

**The answer is on your calendar.** Use the Google Calendar connector, which gives Claude access to your calendar information. It is documented on its own page, apart from Gmail, so look there for its details.

**The answer is in a stored file.** Use the Google Drive connector. With it, Claude searches your Drive files and reads them.

**A document, spreadsheet, or presentation needs changes.** Look to the Google Workspace connectors, which let you edit Google Docs, Google Sheets, and Google Slides live.

| Need | Connector |
|---|---|
| Find what a colleague wrote about a deadline | Gmail |
| Check calendar information | Google Calendar |
| Locate and read a file in Drive | Google Drive |
| Edit a Doc, Sheet, or Slides deck live | Google Workspace connectors |

If your organization uses Outlook for mail, turn to Microsoft 365 instead of the Gmail connector.